A home-brewing companion written in Python needs a few lines that shrink long brew-day chats yet leave the two latest exchanges untouched.

Keep-tail compaction, in beta on Claude Platform, does this in three moves: slice the history, ask the Claude API to summarize the older slice, and rebuild.

```python
KEEP_TURNS = 2
split = -2 * KEEP_TURNS
older, recent = history[:split], history[split:]
summary = client.beta.messages.create(
    model="claude-opus-5-6",
    max_tokens=16000,
    system=SYSTEM,
    betas=["compact-2026-09-04"],
    messages=older,
    compaction={"type": "summarize"},
)
if summary.stop_reason == "compaction":
    history = [{"role": "assistant", "content": summary.content}, *recent]
```

`SYSTEM` is the app's system prompt and `client` is `anthropic.Anthropic()`. The summary returns to the history as an `assistant` message, with the recent messages unpacked behind it. The rebuild is conditional: with any `stop_reason` other than `"compaction"`, the assignment is skipped and `history` stays as it was. The conversation needs more turns than it keeps, so that `older` is never empty.